A newsletter tool has spent months tuning its prompts so that every issue reads in one recognizable voice. Moving that tool to Claude Sonnet 5 calls for a second look at those instructions, because long-form prose can shift whenever the underlying model is new. The check compares what the existing style prompts produce on Claude Sonnet 5 with the voice the product needs, treating the new model's writing as the baseline for the re-evaluation.